Which bucket failures should you hand to Anthropic? In the Enterprise Frontier Safeguards (EFS) beta, if your Google Cloud Storage bucket broke for a reason other than grants or settings, a deleted custom role, or a disabled key version, contact your Anthropic account team. When the culprit is a changed grant or setting, you can fix it yourself. Reuse the same values as before, make sure nothing in the plan gets destroyed, and apply again.